Later commands in the code-modernization plugin, `brief` above all, read two things from the readiness report: the human's answers to the preflight questions and the Check 6 finding on scope. For that reason both come first, ahead of the per-check table (✅, ⚠️ or ❌, what was found, the fix) and the per-command verdicts of Ready, Ready-with-gaps or Not ready. The session shows the table too, then the most important fix if anything is red and a pointer to `/code-modernization:modernize-assess $system`. The modernize-preflight command saves this report as `analysis/$system/PREFLIGHT.md`.